**Does computer use have its own price list? I pictured a fee for each click, with screenshots thrown in free.**

Claude's computer use tool follows standard tool use pricing, and screenshots aren't free. On top of the tokens for the tool definition, two things consume tokens during a session. Screenshot and zoom images that your application returns in tool results are billed as image input. The tool execution results you send back to Claude count as well.

Adding the bash or text editor tool alongside computer use brings that tool's own token costs, which are separate from the computer use figures. A budget for an agent that uses all three should therefore cover the definition overhead, the returned images, the returned results, and the bash and text editor costs.